An integration that runs Claude Sonnet 5.5 with thinking (the model's reasoning step) turned off needs review before its model ID changes to `claude-sonnet-5-6`. Anthropic warned on December 21, 2026, that turning thinking off is one of the patterns that can break after this upgrade. The reason lies in how the successor works: Claude Sonnet 5.6 keeps thinking on at all times.